**Case study: scoping a language-tutoring agent that remembers its students**

Tomás was asked to estimate the work of giving a tutoring agent a memory. The agent ran on Claude Managed Agents, and every lesson began from a fresh context, so a student's recurring grammar mistakes were forgotten each time. Memory stores, which carry such information across sessions, fit the need, and he planned one small store per student.

His first concern was reach, as the company had not settled on where to host. Memory stores turned out to be offered on the Claude API, Amazon Bedrock, Claude Platform on AWS, and Claude Models on Google Cloud (Anthropic managed), in beta on all four.

Beta status meant request headers. Claude Platform uses beta headers to open up experimental features and new model capabilities before they join the standard API, and two of them matter here. Memory store requests take `agent-memory-2026-07-22` on three of the platforms and `managed-agents-2026-04-01` on Amazon Bedrock. Tomás made the value a deployment setting instead of a constant.

Because the infrastructure team leaned toward Bedrock, he added a separate line to the estimate. The feature covers all models there, still in beta, and the setup is done by following AWS's documentation, so he reserved time to work through it.

The last item came from thinking about the lessons themselves. Each lesson would be a session, and sessions are stateful resources whose transcripts persist until the developer deletes them. A year of daily lessons would leave a year of transcripts unless the application removed them, so transcript deletion became its own task in the plan.